`top_k`, `top_p` and `temperature` should all be deleted from a Messages API request before its model ID changes to `claude-opus-5-6`. A prefilled assistant turn at the end of `messages` (`Messages` in C# and Go) has to be deleted as well. Claude Opus 5.6 can respond to either one with a 400 error. This Python call carries no sampling parameters and ends on a user turn:

```python
client.messages.create(
    model="claude-opus-5-6",
    max_tokens=16000,
    messages=[{"role": "user", "content": "..."}],
)
```